Hebbia has a listing in the Claude marketplace on claude.com, where it carries the tagline "AI for financial rigor". The listing describes the Hebbia MCP server, the component through which Claude connects to Hebbia, and says that it brings Hebbia's institutional intelligence into Claude. An "Add to Claude" link appears on the listing page beneath the tagline.